Suppose a web app already shows a few sign-in choices and its team wants Claude to be one more. They place a new link beside those choices and point it at a route on their own back end that begins the sign-in, which in Anthropic's sample is written `href="/auth/claude"`. What they have added is the Claude sign-in button. Because it belongs to Claude Platform OAuth, which is prerelease beta software, the team should expect that endpoints, parameters and behavior can change, and that it might not fit production use.